Hana, a research librarian, wants her agent to consult only a handful of journal sites. She tightened the sandbox's network settings, yet the agent's web lookups still reach other sites.

In Claude Managed Agents, environment networking does not govern `web_search` and `web_fetch`, which run on Anthropic's servers, and the Console's org-level web settings do not apply either. Their reach is limited on each tool's own entry in the toolset's `configs`, using `allowed_domains` or `blocked_domains`. An entry takes one or the other, with 1–64 plain hostnames, and subdomains are covered. Each tool has its own list, so Hana sets both.

A blocked `web_fetch` returns the error result `url_not_allowed`, while `web_search` omits disallowed results. The same entries also accept `max_content_tokens` for `web_fetch` and `user_location` for `web_search`.